**`javascript_exec`, `read_network` and four more string members**

`javascript_exec` and `read_network` return a plain string from a custom driver, and so do `read_console`, `find`, `get_page_text` and `read_page`. Those six are members (browser actions) of the beta browser toolset in Anthropic's Python and TypeScript SDKs. Claude reads whatever string the member returns. The one substitution is for an empty string, which Claude reads as `(empty)`.